Although List Workspaces (`GET /v1/organizations/workspaces`) belongs to the Claude API's beta organization API, a beta header is not a required part of the request. A caller who wants to pass AnthropicBeta values can send an array of them in the optional `anthropic-beta` header. A version string, for example `2026-10-21`, travels in a separate header, `anthropic-version`, which is also optional on this endpoint.